To show growth, margins, cash generation and alternative outcomes in an equity research initiation report, Anthropic's template pairs each topic with a chart type. Revenue growth gets an annotated line, gross margin a line chart, and operating margin either a waterfall or a line. Free cash flow uses a combined bar and line chart, key operating metrics a multi-panel dashboard, and the Bear/Base/Bull scenarios a grouped bar chart. These accompany two must-have revenue breakdowns on the Financials pages of `report-template.md`, the initiating-coverage skill's template in the anthropics/financial-services repository.